**Our archived transparency log checkpoints were signed by a key Anthropic has since retired. I take it they're useless now?**

They remain usable. After a planned rotation of the signing key for the Access Transparency transparency log (beta), the earlier keys are still listed in the verifier key set, so old checkpoints continue to verify against it.

What changes is the `axt-verify` flag. `--from` requires the file's signature to verify under the ECDSA key built into your release, and fails otherwise. When the key that signed your archived checkpoint has rotated out, pass the file with `--from-trusted` in place of `--from`. With either flag, the origin in the file must be your own log's origin, or verification fails with exit status `1`.